An engineering manager names an environment "payments-team" and places her group's private deployment keys on its runner host, assuming only her team will use it. It is a Claude Code self-hosted environment, in public beta on Team and Enterprise plans, and the assumption is wrong.

Dispatch has no per-environment access control. Any member of the Anthropic organization can dispatch a session to any of its environments. If an Owner routes Claude Tag channels to the environment, anyone the Claude Tag access setting admits can start channel sessions there. By default that is anyone in the connected Slack workspace, with or without a Claude account.

She should treat the host as reachable for code execution by all of those people, and keep on it only data and credentials that every one of them is allowed to read.